**Testing a template without usable real data**

Substituting real-life values into a prompt template's placeholders is one way to test it, but it isn't always available. Sometimes no such values exist, and sometimes the ones on hand can't be used in testing for privacy reasons. Either way, Claude can invent the values through the Claude API. This technique is the subject of Anthropic's Claude Cookbook notebook from August 16, 2024, titled "Generate synthetic test data for your prompt template."